An animation studio's Mac administrator, Sunniva, has one settings profile for the whole computer and another for individual artists. She wants to know which files Claude looks at and how to divide settings between the two.

On macOS, Claude Desktop on third-party (3P) reads two managed (MDM) locations and one local location:

```
Machine: /Library/Managed Preferences/com.anthropic.claudefordesktop.plist
User:    /Library/Managed Preferences/<user>/com.anthropic.claudefordesktop.plist
Local:   ~/Library/Application Support/Claude-3p/configLibrary/
```

The first two are managed locations. The third is the local directory that the in-app configuration window writes to.

Sunniva shouldn't divide the settings at all. When a Mac has two managed profiles for Claude Desktop, every key goes in the machine profile. She moves the keys from the artists' user profiles into the machine profile, then fully quits and reopens the app, since configuration takes effect at launch.